Five kinds of media data can reach a Zoom RTMS client over the media WebSocket, and the client tells them apart by a number. In the Zoom plugin's RTMS lifecycle guide (anthropics/knowledge-work-plugins), chat is 18, transcript is 17, screen share is 16, video is 15 and audio is 14. The number is found in the `msg_type` field of the parsed message, which the handler branches on:

```javascript
mediaWs.on('message', (data) => {
  const msg = JSON.parse(data);
  
  switch (msg.msg_type) {
```